**Why a clicked link or redirect bypasses your URL check**

Claude clicks a link and lands on a site your policy would have refused, or a page redirects, or it issues its own requests. In the beta browser toolset of the Claude Python and TypeScript SDKs, none of these triggers your check, and catching them requires request interception inside your browser driver. The cause is the reach of `url_policy` (TypeScript: `urlPolicy`): only `navigate` calls are shown to it.